Could a vendor's employees read the prompts a customer sends, and could those prompts feed the vendor's models? The first question turns on whether prompts, documents and data are treated as confidential, and on any "quality review" or human-review carveout giving vendor staff access. The second turns on whether inputs are used to train, fine-tune or improve models, whether an explicit prohibition or opt-out exists, and which default applies, opt-in or opt-out. Both checks are assigned to Claude by the vendor-ai-review skill in Anthropic's claude-for-legal repository.